On his first morning with a Claude Team account, a backend developer called Dmitri spends ten minutes debating which model to use for a refactoring job and a design memo. He is tempted to test all four before doing any real work.

He can begin with what is already selected. Claude Opus is the default model on the Pro, Max, Ultra and Team plans, and Anthropic recommends starting with Opus for most coding and knowledge work. After seeing what comes back, Dmitri moves up or down based on the scope and complexity of the work and on how much cost and speed matter to him. Moving up means Fable, if his plan provides it, and moving down means a less capable model such as Sonnet. Some plans and organizations start users on Sonnet, in which case Sonnet is the starting point.